**Weird one: S3 copies started failing on a connector that uses a saved key, not the proxy's identity. I thought the Agent Proxy's cloud call blocks only hit identity entries?**

Mostly they do, but copies are the exception. With `SELF_HOSTED_AGENT_PROXY_BLOCK_DANGEROUS_CLOUD_CALLS` set to `all`, or with the `storage` type in its list, S3 and Cloud Storage copies made with another credential, such as a saved key, can also fail on the self-hosted Agent Proxy.

The reverse matters as well. None of the other types (`secrets`, `credentials`, `compute`, `read-only`) applies to those credentials, so the variable won't restrain a saved key beyond copies. Limit such credentials through their own permissions.